# Troubleshooting MCP `resources/read`

The entries below concern the `resources/read` method of the Model Context Protocol (MCP) under the 2026-07-28 schema. A client uses this method to read a specific resource URI from a server.

**The request fails schema validation although it has a URI.**
A `params` object such as `{"uri": "file:///project/src/main.rs"}` is incomplete. `ReadResourceRequestParams` requires `_meta`, a `RequestMetaObject`, as well as the `uri` string. Omitting `inputResponses` (type `InputResponses`) or `requestState` (a string) is not the cause, because both are optional.

**The client refuses a URI that does not start with `file://`.**
That restriction comes from the client's own code. The `uri` parameter can use any protocol, and its interpretation belongs to the server. Remove the check and send the string on.

**The client crashes on a successful response because `contents` is missing.**
Success is delivered as a `ReadResourceResultResponse`, which has `jsonrpc: "2.0"`, an `id` and a `result`. That `result` has two possible types:

```typescript
interface ReadResourceResultResponse {
  jsonrpc: "2.0";
  id: RequestId;
  result: InputRequiredResult | ReadResourceResult;
}
```

The `contents` array is a field of `ReadResourceResult`. Code that reads it unconditionally has ignored the `InputRequiredResult` case. Inspect `resultType` first, since it indicates the type of the result and lets the client determine how to parse it. Servers on this protocol version MUST include `resultType`. When a server on an earlier version leaves it out, the client MUST treat the absent field as `"complete"`.